Prompt caching prices on Claude Platform combine with other pricing modifiers instead of replacing them. The multipliers for cache writes (storing a prompt prefix) and cache reads (reusing one) stack with modifiers such as the Batch API discount, long context pricing and data residency. Where a model is priced by prompt length, tokens read from the cache and tokens written to it both count toward the request's prompt length, so caching part of a prompt does not shorten it for that purpose.